The four statuses besides Linked in Claude Platform's Verification Portal split evenly on whether the cloud account has been linked:

| Status | Linked already? |
| --- | --- |
| **Waiting for verification** | No |
| **Verification failed** | No |
| **In progress** | Yes |
| **Taking longer than expected** | Yes |

The last two describe Anthropic's sharing of your existing user profiles with the account, which is either still running or has stalled. Open the account from the **Linked accounts** page to act on its status.